Ahead of a holiday sale, a retailer's developer raises the shopping assistant's workspace to 6,000 requests per minute. The call succeeds, yet hours later traffic is still held to 4,000.

Nothing failed. When a workspace value exceeds the organization's limit for the same limiter type, Claude Platform's Rate Limits API stores it but enforces the lower of the two. The response of the Set Workspace Rate Limits endpoint reports the organization's value in `org_limit`:

```json
{
  "type": "requests_per_minute",
  "value": 6000,
  "org_limit": 4000,
  "source": { "type": "workspace" }
}
```

Here 4,000 applies. A script can compare `value` with `org_limit` for each item in `limits` and warn when the override is the larger number. More room than 4,000 requires requesting a higher organization limit. Setting workspace limits takes Admin API credentials and isn't available on Claude Platform on AWS.